# On-call reference: change a setting or leave the runner alone

This card is for people on call for Claude Code self-hosted runners, the processes that serve cloud sessions in a self-hosted environment (public beta on Team and Enterprise plans). Some symptoms need a configuration change, and others come from a runner that is still running.

**Change a setting**

| Symptom | Action |
|---|---|
| The pod is killed mid-drain | Set `terminationGracePeriodSeconds` no lower than the value the runner logs at startup |
| A session fails with `Out of memory. The kernel killed` | Allocate more memory to the runner |
| A fresh clone delays starts | Supply a pre-warmed checkout, or confirm the runner uses the one you already supply |
| The runner clones, then exits after one session | Reduce `CLAUDE_RUNNER_FETCH_DEPTH`, which defaults to 50 commits, so less history is fetched |

The two clone rows assume that the runner does its own cloning. A `checkout` hook takes the place of that clone, so on a runner that has one, examine what the hook does.

**The runner is still running**

A `[runner:log]` line that ends `was paused or too slow` calls for no restart. It reports lost output: until the stdout or stderr stream named in the line was read again, everything except its newest 256 KiB of lines was discarded. Runners started with `--log-file` have those lines in the file.

`Nobody can read this process's stdout anymore` appears when the reader of stdout has gone away. Stdout stays silent for the remainder of the run, but the runner keeps going. Switch to reading stderr, because this message and the status lines after it, `[runner:fatal]` lines among them, are written there as long as stderr is open.